**YUV-to-RGB conversion in the Zoom Video SDK for Linux**

YUV-to-RGB conversion is described as required for rendering in the Linux Video SDK guide of the partner-built Zoom plugin, which lives in Anthropic's knowledge-work-plugins repository. The Raw Data Pipe, the SDK's frame-delivery path, supplies video in YUV420. Most UI frameworks, the guide says, expect RGB or RGBA pixels rather than YUV, so raw frames have to be converted before they are drawn.